The `view` command is how the text editor tool workflow gets under way on the Claude API. Once a request includes the tool and a prompt that might require examining or modifying files, a model such as claude-opus-5-6 assesses what it needs to look at. The API response then contains a `tool_use` content block asking to examine a file's contents or list a directory's contents:

```json
{
  "type": "tool_use",
  "id": "toolu_01A09q90qw90lq917835lq9",
  "name": "str_replace_based_edit_tool",
  "input": {
    "command": "view",
    "path": "primes.py"
  }
}
```